A developer joining a public aquarium's web team inherits a task: change a setting on the ticket-scanner key that Claude uses in Slack. His predecessor left no ID for it, and some keys were entered by hand in claude.ai.

Listing the Claude Tag Bundle's credentials solves this. The Claude Tag API (beta, Claude Enterprise organizations only) returns a paginated list, newest first, and includes credentials that people added outside the API. In the Python SDK, the loop fetches more pages as needed:

```python
client = anthropic.Anthropic()

credentials = client.beta.organization.claude_tag.bundles.credentials.list(
    "capp_011CZkZjLP1cWxj5EtMmdgbq"
)

for credential in credentials:
    print(credential.id, credential.display_name)
```

The argument is the Bundle's `capp_` ID, and the Enterprise Admin API key needs `read:claude_tag`. The same call serves for auditing what the Bundle holds.